# Two calls, two jobs: `skills.create` and `beta.agents.create`

Putting a custom skill to work in Claude Managed Agents (beta) through the Python SDK takes two separate calls. A custom skill is a directory of domain instructions that you author. One call stores it in your workspace, and the other hands it to an agent.

**The first call uploads.**

```python
import anthropic
from anthropic.lib import files_from_dir

client = anthropic.Anthropic()

skill = client.skills.create(
    files=files_from_dir("example_skill"),
)

print(f"Created skill: {skill.id}")
print(f"Latest version: {skill.latest_version_id}")
```

Its input is the local directory `example_skill`. Its result carries the skill's `id` and `latest_version_id`. No agent is mentioned at this stage.

**The second call attaches.**

```python
agent = client.beta.agents.create(
    name="Financial Analyst",
    model="claude-opus-5-6",
    system="You are a financial analysis agent.",
    skills=[
        {"type": "anthropic", "skill_id": "xlsx"},
        {
            "type": "custom",
            "skill_id": "skill_01AbCdEfGhIjKlMnOpQrStUv",
            "version": "latest",
        },
    ],
)
```

Skills are attached at the moment the agent is created, by way of the `skills` array (spelled `Skills` in C# and Go). Every entry states a `type` and a `skill_id`, while `version` may be included or left off. This agent on `claude-opus-5-6` mixes both kinds of skill in one array: Anthropic's pre-built Excel skill and a custom one.

**What links them.** The only value that passes from the first call to the second is the skill's ID. Replace the sample `skill_01AbCdEfGhIjKlMnOpQrStUv` with the value printed from `skill.id`. The `xlsx` entry needed no first call, since pre-built skills are already available in every workspace.

The call paths also differ: the upload uses `client.skills`, and agent creation uses `client.beta.agents`. Amazon Bedrock does not follow the upload step, because its agents get skills from folders without the Skills API.